**Is there a pattern to Managed Agents event names?**

*I'd like to route them by prefix rather than treat each string as unrelated.*

Yes. The type strings for the events that you send to and receive from a Claude Managed Agents session (beta) follow the convention `{domain}.{action}`. The part before the dot is the domain, and the part after it is the action. In `user.message`, the domain is `user` and the action is `message`. `agent.message` shares that action under the `agent` domain, and `session.error` pairs the `session` domain with `error`. For types like these, the text before the dot gives you the prefix to route on.